No server check happens by default before Claude Managed Agents (beta) forwards a call to a tool implemented in your own code. To add one, select `auto` so the server evaluates calls; select `always_ask` where effects are permanent or where a forwarded end-user message by itself should not trigger the action. The policy outcome only protects you if your application respects it and executes allowed calls alone. These are custom tools, and their unchecked default policy is `always_allow`.